A communications manager has minutes before a press call and needs to know at a glance whether a statement holds up and how sure the finding is. He does not want to dig through paragraphs to find the conclusion.

The `/fact-check` command of the research agent in Anthropic's claude-agent-sdk-demos repository defines an output template titled "FACT CHECK REPORT" that puts this information in its header:

```
FACT CHECK REPORT
━━━━━━━━━━━━━━━━━━━━━━━━━━━━━━━━━━━━━━━━
Claim: [Original claim]
Verdict: [TRUE / FALSE / PARTIALLY TRUE / MISLEADING / UNVERIFIABLE]
Confidence: [HIGH / MEDIUM / LOW]
━━━━━━━━━━━━━━━━━━━━━━━━━━━━━━━━━━━━━━━━
```

The Claim line repeats the original statement, so he can confirm what was checked. The Verdict line gives one of five outcomes. The Confidence line is separate and takes one of three levels, HIGH, MEDIUM or LOW, so he reads both the ruling and how firmly it is held.